**What does `/apollo:sequence-load` actually do, and where does it come from?**

It is a skill called `sequence-load` in the Apollo plugin for Claude Code and Cowork, a partner-built plugin kept in Anthropic's GitHub repository anthropics/knowledge-work-plugins. You invoke it as `/apollo:sequence-load`. Its job is to find leads that match your criteria and bulk-add them to an outreach sequence in Apollo.io. One flow covers four pieces of work: enriching the leads with contact details, creating contact records for them, deduplicating those contacts, and enrolling them in the sequence. The plugin runs on the Apollo MCP Server, which it configures automatically when installed.